Running a query or an aggregation, checking a schema or its indexes, and reading or writing documents can all be done by describing the task to Claude in natural language. The plugin that makes this possible is MongoDB Atlas, found in the Claude marketplace. Its listing says that it works against any MongoDB cluster or Atlas project, so a user could, for instance, ask Claude which indexes exist on a collection and then ask it to run an aggregation on the same data.